When information is spread across several Google Sheets spreadsheets, it can be consolidated into a single one, and when data is disorganized, it can be cleaned up and restructured into orderly rows, columns and sheets. Claude can delegate both jobs to a specialized spreadsheet agent. That agent comes from Autosheet, the Talarian plugin listed in the Claude marketplace.